Only four pages of a lengthy grant report contain the tables that a nonprofit coordinator wants checked visually, and turning every page into an image seems wasteful. The example DOCX skill in Anthropic's article "How to create Skills" (November 19, 2025), a file of custom instructions for Claude on handling Word documents, shows how to limit the range. After the Word file has been converted to PDF, the tool `pdftoppm` accepts two options: `-f N` sets the first page to convert and `-l N` sets the last. So `-f 2` starts from page 2, and `-l 5` stops at page 5.

```bash
pdftoppm -jpeg -r 150 -f 2 -l 5 document.pdf page  # Converts only pages 2-5
```

With her tables on pages 2-5, this command produces JPEG images of those pages at 150 DPI and skips the rest.